A technical writer named Hana reviews a nightly report of pages that an agent saved, and several long-existing pages keep showing up labeled "new file." The developer behind the report applied that label whenever the list of changes came back empty.

That shortcut misreads the `Write` tool in the TypeScript Agent SDK. Its output, `FileWriteOutput`, holds the diff hunks in `structuredPatch`, and a newly created file is only one of four cases that leave the array empty. It is also empty when the write changed nothing, when the diff timed out, and when the overwritten content was larger than about 10 MB, in which case Claude Code skips the diff.

The same output has a `type` field, `"create"` or `"update"`, which suits the label:

```typescript
function label(output: { type: "create" | "update" }) {
  return output.type === "create" ? "new file" : "updated file";
}
```